**Deciding whether AI Social Hub by MakeBox fits your work**

Three questions sort out whether the AI Social Hub by MakeBox plugin, found in the Claude marketplace, matches what you need.

*Does your work fall within the areas it covers?* The plugin links Claude to an authorized location in a CRM, a customer relationship management system. According to its marketplace listing, the link is meant for social planning, contacts, conversations, calendars and deals. If your tasks are among those five, the plugin addresses them.

*Can you meet the access requirements?* You need to sign in to MakeBox and connect your CRM location. Access over MCP, the Model Context Protocol that lets Claude use external tools, is a separate subscription, so count it as its own item when you plan.

*Are the tools you want exposed by the connector?* The plugin's social-workflow component is described as helping an authorized AI Social Hub & CRM user manage four kinds of work: social content, customer conversations, bookings and sales. That description ends with a limit, "where the connector exposes those tools." Suppose you want help managing bookings. The social-workflow component assists with bookings when you are an authorized AI Social Hub & CRM user and the connector makes booking tools available. The same condition applies to social content, customer conversations and sales.